**Beginner question: my Claude agent loops for a long time and drags everything it has ever seen into each new request. Do I have to write my own cleanup logic?**

The Claude API has two features for this, which together manage the context lifecycle, meaning what a session keeps as it grows. Context editing clears tool results that have gone stale. Automatic compaction, which works with a threshold, stops a long agent loop from carrying its whole history forward.

They solve different problems: one removes old tool output, and the other deals with the accumulated conversation. Both pay only on a session long enough to need them. With context editing, each clear also costs a prompt cache write, so a few large clears are better than many small ones.